**Which endpoints does the Managed Agents data-handling status cover?**

*Need the exact paths for our API inventory. Is it just sessions?*

Three endpoints, not one. The data-handling status for Claude Managed Agents (beta) applies to:

- `/v1/agents`
- `/v1/sessions`
- `/v1/environments`

That status has two parts. For zero data retention (ZDR), Managed Agents is not eligible, except for self-hosted Managed Agents under Legacy ZDR. For HIPAA, it is not eligible, and this holds for all Managed Agents sub-features, webhooks included. In your inventory, record both parts against each of the three paths, since agents and environments are listed alongside sessions.